Two different questions are asked of a replayed `thinking` block on Claude API models with preserved thinking, such as Opus 5.5+: does the conversation before it still match, and can the current model read it? When evaluating a harness after migration fixes, entries from the second question, the model check, are tallied apart from entries from the first. Only the first tally has to reach zero on the test slice. Those are the `prefix_binding_mismatch` entries, the subject of the Arm 3 target in the three-arm protocol.